Even when no standard code can be found for a math prerequisite, the prior concept can always be described in words. For that reason a teacher plan has no excuse for an empty or vague statement of its prerequisite, and it must also show how the prerequisite was reached, whether by Knowledge Graph lookup, Common Core proxy or plain-language fallback. The `k12-lesson-differentiation` skill in Anthropic's k12-teacher-skills repository places that statement on the plan's "Grounded in prerequisite" line.